**Two groups of tools in PowerPoint (By Anthropic): a comparison**

The PowerPoint (By Anthropic) extension for Claude supplies 11 tools, each a named operation on Microsoft PowerPoint. They are easier to remember when sorted by what they act on. Five work on a presentation as a whole, and six work on slides and the content placed on them.

| | Presentation-level tools | Slide and content tools |
|---|---|---|
| Number | 5 | 6 |
| Acts on | The whole presentation | Slides and their content |
| Tools | `create_presentation`, `open_presentation`, `save_presentation`, `close_presentation`, `export_pdf` | `add_slide`, `delete_slide`, `get_slide_content`, `set_slide_title`, `add_text_to_slide`, `insert_image` |

Four of the five presentation-level names end in `_presentation`: create, open, save and close. The fifth, `export_pdf`, breaks that pattern and is the only tool whose name mentions a file format.

Among the slide and content tools, `add_slide` and `delete_slide` form a pair for changing which slides a presentation contains. One tool, `get_slide_content`, is named for retrieving what a slide holds. The remaining three are named for putting material in place: `set_slide_title` for the title, `add_text_to_slide` for text and `insert_image` for images. Of these six, `insert_image` alone lacks the word "slide" in its name.

Together the two groups account for all 11 tools. Both groups operate a Microsoft application, but the extension that supplies them is neither affiliated with nor endorsed by Microsoft Corporation.